Who picks the authorization server when a Model Context Protocol (MCP) server advertises several? The MCP client does. A server may list more than one authorization server in the Protected Resource Metadata document it returns, and version 2026-07-28 of the MCP specification makes choosing among them the client's job. The guidance for that choice comes from the OAuth 2.0 Protected Resource Metadata standard, specifically RFC 9728 Section 7.6 "Authorization Servers".